Tomás is the only HR person at a design agency, covering hiring, new-hire setup, reviews, pay questions and policy. He wants ready-made help instead of a blank chat, but his IT admin controls which add-ons are available.

The Human Resources plugin for Claude Cowork covers his range: recruiting, onboarding, performance reviews, compensation analysis and policy guidance. It ships with `/performance-review` and other people-ops skills as a starting point, and he can add it during setup.

The plugin is optional if his goal is a custom `/manager-review` skill, a reusable review process built from his own framework. When an admin manages plugins and Human Resources isn't available yet, Tomás can skip that step. The prompt asking Claude to build `/manager-review` from the documents in his working folder works without the plugin.